Stopping schedules and workflows is a restore step for self-hosted Claude Managed Agents backups taken on release 0.20.0 or later. Such a backup can hold work that restarts as soon as a server starts, namely scheduled deployments and dynamic workflow runs that were open at backup time. Do this step before you start the server. Skip it if the backup comes from an earlier release.